A `traceparent` header whose sampled flag is off suppresses Claude API tracing for that request. The header is the W3C trace context that a client attaches to a request, and with the flag turned off, the API emits no OpenTelemetry span for the request. An enabled destination that covers the workspace doesn't change this, so the header is worth inspecting when API spans are absent.